Nobody at a boat-rental booking company may click "accept" on anything until counsel has read it. The engineer who will let marinas' rental desks pay for their own Claude usage is asked to forward the documents beforehand.

Creating an OAuth app for Linked billing in the Claude Console includes a checkbox, **I accept Linked Billing Terms on behalf of** the organization. The terms behind it are the Linked Billing Beta Terms, at anthropic.com/legal/linked-billing-terms.

A second layer covers the underlying service. Claude Platform OAuth is a Beta Service, meaning prerelease software, provided under the company's agreement with Anthropic, such as the Commercial Terms of Service (anthropic.com/legal/commercial-terms), and under the Service Specific Terms (anthropic.com/legal/service-specific-terms). The engineer can send counsel the Linked Billing Beta Terms, the company's agreement, and the Service Specific Terms together.